**I'm curious what "breaking a query into sub-questions" looks like in practice with Claude and LlamaIndex. Any real output?**

The Claude Cookbook SubQuestionQueryEngine recipe (March 1, 2024) logs an example. It has two tools, `uber_10k` and `lyft_10k`, each a query engine over that company's 2021 10-K filing. The query "Compare revenue growth of Uber and Lyft from 2020 to 2021" produced this:

```
Generated 4 sub questions.
[uber_10k] Q: What was Uber's revenue in 2020?
[uber_10k] Q: What was Uber's revenue in 2021?
[lyft_10k] Q: What was Lyft's revenue in 2020?
[lyft_10k] Q: What was Lyft's revenue in 2021?
```

Every sub-question went to the tool shown in brackets and got its own answer; `uber_10k`, for instance, reported $11,139 million for 2020 and $17,455 million for 2021.